A marketplace archive in Claude for Government is an uploaded file that holds several plugins, from which the administrator selects the ones to add. Every plugin in it occupies its own subdirectory, and the archive's marketplace listing points at those subdirectories. Only plugins whose files are packaged inside the archive get added. If a listing entry points to a plugin hosted somewhere else, that entry is skipped.